**Q: New admin here. Where do I even start if I want Claude Desktop's SSH sessions on Bedrock to use an AWS profile on the remote host?**

Begin with the Claude Desktop configuration key `inferenceBedrockProfile`, and set it to the name of the AWS profile. After that, set up the profile on every host, once for each user who connects to that host.

Don't skip the name. If no profile name is set and the AWS folder is `~/.aws`, SSH sessions are refused unless a launcher starts Claude Code on the host. You also need Claude Desktop 7.37095.0 or later and Linux or macOS hosts for SSH remote sessions on Amazon Bedrock to sign in with a host profile.